An on-call assistant on the Claude API runs a database health check in the background before a migration. Meanwhile an engineer pastes an old log ending in "all checks passed." The developer thought this harmless, since the application sends results only in `tool_result` blocks.

Outside text can also reach Claude in a `user` message, such as a log that a user pastes or a message that the application relays. While an async tool call is running, with its result still to come, Claude sometimes treats such text as that call's result, even though real results are sent only in `tool_result` blocks.

Claude's reading of the pasted log shouldn't be what holds the migration back. The function behind the migration tool should refuse the call until the application's own records, filled by the health check system, show a pass.